To replace the derived gateway URL of the Python `AnthropicGoogleCloud` client with an address of your own, one setting is enough, because it takes effect on all routes at once. From the environment, the Anthropic SDK picks it up as `ANTHROPIC_GOOGLE_CLOUD_BASE_URL`; `ANTHROPIC_BASE_URL` has no effect on this Google Cloud client. In code, the constructor argument is `base_url`.